A high school debate coach wants new boards in Zoom for different occasions: a blank one for practice, one drawn from a diagram she has already scripted, and others for specific sessions. She asks how many ways she has to start a board from her Claude chat.

Zoom Whiteboard for Claude, a plugin in the Claude marketplace, has five creation tools:

```
create_a_whiteboard
create_a_whiteboard_by_script
create_a_whiteboard_for_brainstorming
create_a_whiteboard_for_meeting_summary
create_a_whiteboard_for_strategy_analysis
```

The first is the general one. The second works from a script, and the plugin generates whiteboards from Mermaid scripts, which are text descriptions of diagrams. The last three are named for a purpose: brainstorming, a meeting summary and strategy analysis. Her practice board matches the first, her scripted diagram the second, and her sessions can draw on the other three.